**Q: New to this. A federation rule creation event in our Claude compliance log has no `target_id`. How do I tell who the rule authenticates as?**

Read `target_type`, which says what the OIDC federation rule authenticates as, then pick the matching field on the `platform_federation_rule_created` activity from `GET /v1/compliance/activities`.

`target_id` is the tagged ID of a service account, such as "svac_...". It is absent when `target_type` is "user" or "oauth_app".

For "user", there is no fixed ID, because user rules find their target by token-claim lookup. `target_lookup_attr`, present only for "user", names the rule attribute whose value resolves the target user.

For "oauth_app", `oauth_app_id` names the targeted OAuth app with a tagged ID such as "clid_...". That field is present only for this target type.